Orion by Gravity, a plugin for Claude, is described in its Claude marketplace listing as working 24/7. The listing names three things Orion does around the clock: it analyzes trends, it uncovers opportunities, and it prepares the user's next move. According to the listing, this work happens before the user even logs in.